**Questions and answers: what the ad-manager skill tells the owner**

These answers describe the Change Playbook, a reference file of the ad-manager skill in Anthropic's small-business plugin.

*Can a proposed change be described only as a percentage?*
No. Absolute dollars are always required. A percentage is allowed next to the dollar amount but never as a substitute for it.

*Why are costs shown per month when the ad platform sets budgets per day?*
Owners think in monthly bills, so Claude is told to convert the platform's daily budgets. Where the daily and monthly figures differ meaningfully, both are shown.

*Is it enough to report how much a change saves?*
The expected loss has to be stated as well. In the playbook's example, pausing a campaign saves USD 1,400 but also ends roughly 12 leads a month, and an owner told only about the saving will be angry in three weeks.

*Does switching a paused campaign back on cost anything?*
Yes. The restarted campaign goes back into the platform's learning period and performs worse for several days. Claude is instructed to tell the owner this.

*May Claude add a guarantee or discount to make ad copy stronger?*
It may not. Inventing a guarantee, a discount or a credential that the owner never claimed is ruled out, and this is one of three checks made before every ad is published.

*What are the other two checks?*
One confirms that the destination link works and goes where the ad promises. The other confirms that each claim about prices, guarantees, response times or licenses is true, because the owner is legally responsible for the ad's content.